**Comparing outbound limits, inbound blocking and routing under Zoom's phone:master scope**

Zoom's classic OAuth scope `phone:master`, which applies to sub accounts' Zoom Phone information, includes three families of APIs that shape how calls move. The names below come from the classic scopes reference in the partner-built Zoom plugin of Anthropic's knowledge-work-plugins repository.

| Family | Objects it acts on | Example APIs |
|---|---|---|
| Outbound calling | Exception rules, countries and regions, customized caller ID numbers | Add site level outbound calling exception rule; Get account level outbound calling countries and regions |
| Inbound blocking | Block rules, blocked lists, blocked statistics | Add an account's inbound block rule; Update a blocked list |
| Call routing | Auto receptionists, shared line groups, call queues, group call pickup objects | Update auto receptionist IVR; Create a shared line group |

The outbound and inbound families differ in the levels they name. Outbound calling exception rules have APIs at four levels: account, site, user and common area. Beside them sit the APIs for outbound calling countries and regions and for customized outbound caller ID phone numbers.

Inbound block rules are named for the account and for the extension. An account's rules can be added, updated, listed and deleted, and Add an extension's inbound block rule works on a single extension. Mark a phone number as blocked for all extensions and List an account's inbound blocked statistics belong to the same family.

Routing is organized mostly by object. Auto receptionists can be added and updated, their IVR (interactive voice response) can be read and changed, and the deletion API is named Delete a non-primary auto receptionist. Call queue members and policies, call handling settings and directory backup routing rules are also covered.